Keywords outside JSON Schema are rejected in structured outputs requests to Claude Opus 5.6 and Claude Sonnet 5.6: the Claude API returns a 400. Structured outputs means JSON outputs (`output_config.format`) and strict tool use (`strict: true`). OpenAPI's `nullable` is one such keyword and a custom `x-order` is another. On these two models, a schema containing the property below gets a 400 on either count.

```json
{"type": "string", "nullable": true, "x-order": 2}
```